**Worked example: testing a noisy workflow, from Fiona Fung's Code w/ Claude SF 2026 talk**

At Code w/ Claude SF 2026, Fiona Fung, Director of Engineering for Claude Code and Claude Cowork, gave leaders a simple way to get started on an AI-native engineering org. A story she told about an earlier team can be followed through her method step by step.

**Step 1: Find the noisiest workflow.** By this Fung meant a workflow that could be the most expensive one, one you might be dreading, or one the team does not look forward to. In her story the candidate was a weekly review. It was expensive, and it put a large number of people in a meeting room.

**Step 2: Ask whether it still serves its purpose.** Fung noticed that everybody in the room was on a laptop except when their turn came to give a status report. Each person would look up, say the status, and return to the laptop. She put one question to the group: "Why are we having this meeting again? It seems like an expensive use of our time."

**Step 3: Act on the answer.** That single question made everyone realize the review wasn't needed, and the team canceled it. In Fung's method, the question of whether a workflow can be automated applies when the workflow is still serving its purpose. The weekly review failed the earlier test, so it was dropped.

**Applying it to your own team.** Fung closed her talk with a question that covers both outcomes: "what's one piece of your engineering workflow that you might consider automating or even dropping altogether?"